Heating-installer firms license a furnace-troubleshooting assistant from a small vendor. Its backend developer wants a programmatic way to see when Anthropic staff accessed the company's data, and she has notes from general guidance that disagree with what a teammate told her about workspaces.

Access Transparency is the fit. It provides a Compliance API record of access to your data by Anthropic personnel, for everything that Access Transparency covers.

The vendor offers Enterprise Frontier Safeguards (EFS) to its customers, so workspace-level rules apply: Access Transparency turns on permanently, one workspace at a time, in the organization that carries customer traffic. Wherever those rules differ from the general Access Transparency rules or from the EFS guide's Access Transparency check, the workspace-level rules replace them. This is true on Claude Platform, Claude Platform on AWS, and Claude Models on Google Cloud (Anthropic managed).